An attachment is the link between a Claude Tag Bundle and a Slack channel or workspace, and Bundle credentials depend on it. Creating a credential with the Claude Tag API, which is in beta for Claude Enterprise organizations only, stores a secret for an outside service in the Bundle. That step alone does not put the credential to use in Slack. Attach the Bundle to each channel or workspace in which Claude should use the Bundle's credentials.